Reaching a trained person at night or on any date in the year is usually possible, because most of the services Claude refers people to never close. The one who answers might be a counselor, a volunteer, or someone with a similar experience behind them, and contact often works through a call, a text message, an online chat, or several of these. The service itself costs nothing. These services are crisis helplines.